Server-side fallback on the Claude API retries refused requests on another model, but it does not promise an answer. With `fallbacks: "default"`, a refusal category can lack a recommended model even though it isn't excluded from fallback, and that request stays refused. A retry can also end in refusal, because the fallback model applies its own safeguards and can decline the request too.